The `model` field belongs in different places on Claude Models on Google Cloud (Google managed), depending on the calling method. This Google-operated offering names the Claude model in the Agent Platform endpoint URL, so the body of a cURL request leaves `model` out. Anthropic SDK code keeps passing `model` in the usual way, and the SDK moves the value into the URL. In Python:

```python
from anthropic import AnthropicVertex

client = AnthropicVertex(project_id="MY_PROJECT_ID", region="global")

message = client.messages.create(
    model="claude-opus-5-6",
    max_tokens=1024,
    messages=[{"role": "user", "content": "Hey Claude!"}],
)
```

Calls to Claude Opus 5.6 return a 403 error unless the project has data sharing turned on or zero data retention approved for that model.